**Where's the off switch for Claude's monthly recap? I've looked through the Reflect page and can't find one.**

The recap has no dedicated toggle. It follows Claude's memory setting: on eligible accounts (Free, Pro, Max and Ultra plans), the monthly recap is available by default whenever memory is on. To disable it, go to **Settings > Your Claude** and turn off **Generate memory from chats**. In the older Settings layout, that setting is under **Settings > Memory**. As long as the memory setting is on, the recap is enabled too. Turning memory off hides the recaps already stored without deleting them.